A warehouse inventory assistant lets Claude run scripts that look up stock levels. One run produced no stock figures, and the developer found `invalid_tool_input` in his logs. He started by inspecting his own stock lookup function.

That is the wrong place to begin. The assistant uses programmatic tool calling on the Claude API, in which Claude writes code that calls custom tools from a code execution container (tool version `code_execution_20260120` or later). In this feature, `invalid_tool_input` signals that the code execution tool itself was given invalid parameters.

The location matters for error handling too. The value is delivered inside the response, as the `error_code` field of a `code_execution_tool_result` error block. To catch it, the developer should examine the `code_execution_tool_result` blocks in the response content and read `error_code` on the error ones.